**Q: I'm new to the Claude for Manufacturing plugin and keep seeing the term "variant manifest." What is it, and what goes in it?**

The variant manifest is the record that the `design-space-explore` skill produces in Step 6 to describe the batch of CAD variants it generated in Autodesk Fusion. It follows the contract in `shared/contracts/variant-manifest.md`, in exactly the shape that the `trade-study-report` skill consumes. At the batch level it records the parameters that were varied and the result of the parametric check, the test of whether those parameters actually drive the model's geometry. Below that, it has one row per variant, holding the variant's ID, its parameter values, its computed properties, its status and its document reference.